**Grading outcomes, not paths**

"Grades outcomes, not paths" is a design rule for the grader, the function that scores outputs in an eval of a Claude application. Under it, the grader checks that the answer is correct and appropriately grounded, and it does not dictate the trajectory, meaning the route taken to the answer. A grader that requires an exact tool-call sequence, a particular phrasing or a specific intermediate step fails a model that solved the task a different valid way.